**What's an easy thing to miss when moving `bedrock-mantle` to `none` for ZDR?**

Project-level modes. On Amazon Bedrock's `bedrock-mantle` endpoint, a retention mode set on a project overrides the account-wide mode. Say your account has three projects and one was given its own mode. After you set the account to `none` for zero data retention (ZDR), that one project keeps its own setting until you change it as well.

So go through your projects and change each one that has its own mode. Two exceptions apply. If a project serves Claude Fable, don't change its mode, because `none` can block Claude Fable; contact your Anthropic account team. If a project is set up for Enterprise Frontier Safeguards, ask the account team before touching it.